**Q: URL for the main Zoom MCP server? And which transport should I pick?**

The `zoom-mcp` skill in the partner-built Zoom plugin for Claude (anthropics/knowledge-work-plugins) lists two endpoints for the main Zoom MCP server, both on the host `mcp-us.zoom.us`:

| Transport | URL |
|---|---|
| Streamable HTTP (recommended) | `https://mcp-us.zoom.us/mcp/zoom/streamable` |
| SSE (fallback) | `https://mcp-us.zoom.us/mcp/zoom/sse` |

Choose Streamable HTTP, since it is the recommended transport, and keep SSE (server-sent events) as the fallback. This is the server for semantic meeting search, meeting-linked assets and recording resources. Zoom Docs use a dedicated server on another host, `mcp.zoom.us`, with its own URLs.